**Q: I'm planning to treat Claude's category scores as a probability distribution. They sum to 1, correct?**

They didn't in the published example. The Claude Cookbook's recipe on extracting structured JSON with tool use (April 3, 2024) had `claude-haiku-5-5` classify "The new quantum computing breakthrough could revolutionize the tech industry." It used a custom `print_classification` tool through the Anthropic Python SDK, with each score described as ranging from 0.0 to 1.0.

Claude returned a score for all five categories named in the prompt, not just the top one: Technology 0.95, Business 0.3, Politics 0.02, Sports 0.01 and Entertainment 0.02. Those values total 1.3, and Technology and Business alone already exceed 1.0.